The Elastic Cloud Serverless plugin for Claude includes two tools with ES|QL in their names: `platform_core_generate_esql` and `platform_core_execute_esql`. Both belong to the plugin's `platform_core_` group of tools. The Claude marketplace listing puts running ES|QL queries first among the things that the plugin lets a user do with an Elastic Cloud Serverless project.